**Q: When did Anthropic start letting people make and share their own AI apps inside Claude, and what was the point?**

Anthropic introduced the ability to build, host, and share interactive AI-powered apps directly in the Claude app in an article dated July 25, 2025, titled "Build and share AI-powered apps with Claude." The stated aim concerned developers: Anthropic wanted them to iterate faster on their AI apps without worrying about the complexity and cost of scaling for a growing audience. The apps take the form of artifacts, pieces of code that Claude creates in the Claude app, which can interact with Claude through an API.